**A stop signal that nobody on the team wrote**

During a code review at a bakery chain, someone notices that each production-planning job gets a stop signal the moment the loop finishes with it. No line in the team's Python code sends one.

The sender is the work poller, `work.poller()` (TypeScript: `new WorkPoller()`; Go: `environments.NewWorkPoller()`), the SDK helper that polls a self-hosted environment's queue in Claude Managed Agents (beta) and hands over each claimed session. Its `auto_stop` option (TypeScript: `autoStop`; Go: `AutoStop`) defaults to `true` (Python: `True`), so it posts a stop for every work item once the loop body is done with that item.

Since the bakery's loop completes each session's work inline, the default fits. Turn the option off in two cases: when the loop calls `handle_item()`, which posts the stop itself, and when the loop launches a sandbox for the item and moves on.